A settings sync with the Claude Tag API (beta, Claude Enterprise organizations only) brings Claude's Slack channels in line with a configuration in version control. It compares each returned channel's stored values with the configuration, sends the settings that differ, and clears the ones that the configuration doesn't declare. Two settings are exceptions: the reply mode, which sets how Claude takes part in a channel, and an environment that is a restricted runner pool, which only some members may use. Be aware that a sync can end running sessions or let Claude answer where it didn't before.